**Q: Does math-olympiad always run all five verifier agents in its vote, or can it stop sooner?**

It can stop sooner. The math-olympiad skill (anthropics/claude-plugins-official) votes on its top-ranked proof with up to 5 verifier agents, and it applies a "pigeonhole early exit": it stops launching verifiers once the outcome is decided. The cases it spells out are these:

- When 2 verifiers say HOLE FOUND, the proof is refuted and the vote stops.
- When 4 say HOLDS, the proof is confirmed and the 5th call is saved.
- After 3 verifiers with 2 HOLDS + 1 HOLE, the outcome is undecided, so 2 more are launched.
- After 3 verifiers with 3 HOLDS + 0 HOLE, 1 more is launched.